Spend limits by user is where Owners and Primary Owners of Claude Team and seat-based Enterprise plans set a monthly usage credit limit for one member. Click the "..." button next to the person, choose "Edit limit", enter the amount, and click "Set limit". Selecting "Set to unlimited" removes that member's own monthly limit, but any organization or seat-level spend limits continue to apply to them.